Each time a request goes out, a screenplay-feedback tool on Claude Sonnet 5.5 reassembles its system prompt from the developer's instruction files, the selected critique mode, and the date. When any piece changes mid-conversation, Claude's earlier reasoning stops being valid.

Claude Sonnet 5.5 has preserved thinking, and its prefix check fails if `system` changed after Claude produced a thinking block. Code that rebuilds the prompt this way should stop changing `system`. New instructions of the developer's own get appended as a system message, meaning a `role: "system"` entry in `messages`. New values, such as the date, are stated in the newest turn. Both stay in place afterward.

One exception applies: text that other people can edit is handled differently. If screenwriters can modify any of those instruction files, that text should not follow the system-message route meant for the developer's own instructions.